**A 503 just means the server is overloaded, so I can retry any Compliance API 503 until it works. Anything wrong with that?**

Yes. A Compliance API 503 is normally transient and retried with exponential backoff, but four kinds fall outside that rule:

1. A small set of 503s from the local session endpoints, which depend on an organization's settings or encryption key rather than on load.
2. A 503 with `error.details.error_code` of `deletion_not_run` that carries the `x-should-retry: false` header.
3. A 503 with the code `organization_data_location_unknown`.
4. A 503 from the Security posture endpoint, which can keep recurring for one organization.

Before retrying, have your client consider which endpoint answered, the error code and the `x-should-retry` header.